Why might Anthropic refuse a customer's requests in a workspace where Enterprise Frontier Safeguards (EFS) is turned on? One reason is that the customer's user profile has no EFS approval yet. Anthropic grants EFS approval to a customer's user profile, and it can turn away traffic for an unapproved customer in such a workspace. The process a platform follows to ask Anthropic for that approval is called onboarding the customer to EFS.